Ski season has ended, and the developer of a resort's trail-report generator is tidying up. She assumed that the winter's AI conversations would vanish once each morning's job finished, so she never wrote any cleanup step.

That assumption does not hold for Claude Managed Agents (beta), which the generator runs on. A session is a stateful resource, and its transcript persists until the developer deletes it. January's transcripts are still there in April, which helps when comparing old reports, and removing them is an action she has to take herself.

For the same reason, Managed Agents is not eligible for zero data retention (ZDR). There is a single exception: self-hosted Managed Agents under Legacy ZDR. In any other setup, she should plan on transcripts being kept until deleted.